# Context compaction: one principle, two implementations

Every turn of a Claude API conversation adds to the message history. By turn 50 of an uncompacted chat, all 50 exchanges are sent on each call. Context compaction addresses this by measuring token usage, requesting a summary once a threshold is exceeded, and continuing from that summary alone.

The Claude Cookbook described two Python implementations in November 2025. They differ in who does the work.

In agentic workflows with tools, the Anthropic Python SDK (0.74.1 or later) does it. A `tool_runner` configured with `compaction_control` notices that the threshold has been reached, sends the summary request and replaces the messages.

In user-driven conversations without tools, that automation is unavailable and the developer takes over each duty. After every response the application totals input, output and cache tokens. If the total is over the limit, it makes an explicit API call for a summary and overwrites its message list with the result. Whatever the user types next builds on the summary, not on the full history. This arrangement serves extended brainstorming, learning conversations of dozens of exchanges, iterative refinement of drafts, designs or solutions, and multi-turn chat products generally. It also leaves the timing and manner of compaction entirely under the developer's control.

Both forms share a cost: summaries compress or omit detail. An agent working through support tickets illustrated this. Its summaries kept each ticket's ID, category, priority, team and outcome, along with overall progress, while full knowledge base articles, finished response drafts and detailed classification reasoning were dropped.

A third option applies to Opus 4.6, where server-side compaction is recommended and requires no SDK-level configuration.